**Can a former customer's Bedrock project be handed to a new EFS customer?**

It cannot. A platform that serves Claude with Enterprise Frontier Safeguards (EFS) on Amazon Bedrock must never give one end customer's project, or their user profile, to another. The newcomer gets a fresh project, whose ID and ARN the platform saves from the response for the linking steps that follow. The AWS CLI command that makes it is `aws bedrock create-project`:

```bash
aws bedrock create-project \
  --name example-co \
  --data-retention mode=aws_review \
  --region us-east-1
```